The `metadata` field of a Claude Platform user profile comes with a warning: don't store sensitive personal data in it. Profile fields, `metadata` and `name` among them, are encrypted with Anthropic's key. That remains true after an organization sets up customer-managed encryption keys (CMEK), although user profiles stay available as a feature.